Deciding on a key type for Claude's customer-managed encryption keys (CMEK) in Azure Key Vault depends on whether the key is new. An RSA key already in CMEK use can't currently be moved to AES, so adding an AES version to it is something to avoid. For a new key, RSA is supported, but Anthropic's strong preference is 256-bit AES in a Premium vault, created with `--kty oct-HSM --size 256`.